A law firm's systems administrator tried to make Claude answer only when mentioned across the entire Slack workspace with a single update, and the request was refused. Claude Tag's `reply_mode`, the setting for how Claude takes part in a conversation, exists only on channels. On a workspace it is always null: an update sending a value is refused, and one sending null changes nothing. No settings level passes a reply mode on, either. The administrator has to store `{"type": "mention_only"}` on each channel, for example in `settings` on the beta Claude API request `POST /v1/organizations/claude_tag/slack_channels`. Any channel that stores no reply mode follows the one chosen in Slack, if one was chosen, and otherwise uses `automatic`.